**Security review question: if our code overrides a tool call from the Claude SDK tool runner loop, is the function guaranteed not to execute?**

There is no guarantee that holds across languages. The tool runner (beta) yields each assistant message before the tools run. Answering those calls yourself, with the assistant message and your own `tool_result` blocks, is called a take-over, and its effect depends on the SDK:

- **Java and Ruby:** the function does not run.
- **TypeScript and PHP:** the function does not run, provided you push a `tool_result` for every call.
- **Python and C#:** the function runs anyway.
- **Go:** no take-over exists.

A check inside the tool's run function, returning a "user declined" result, works in every SDK. For human approval, Anthropic recommends a manual loop.